**Q: Code Review seems to ignore our `REVIEW.md` completely on pull requests into `staging`. That branch has a classic protection rule, and our default branch has no protection. What's going on?**

In that setup, Claude Code's Code Review reads no `REVIEW.md` at all. Whenever it can't confirm a repository's branch protection settings, it reads no copy of the review instruction file and none of the related files. An unprotected default branch combined with a base branch that has only a classic rule is one such case.

You have two fixes. Protect the default branch with a classic rule or a qualifying ruleset, and reviews read its copy. Or protect `staging` with a qualifying ruleset, such as one with **Restrict updates** turned on, and reviews read the copy on `staging`.